**"Remove org-wide installation" vs. "disconnect the Grid": same effect on Claude Tag transcripts?**

No, the outcomes are opposite. On a Slack Enterprise Grid, removing the organization-wide installation does not delete Claude Tag session transcripts. Disconnecting the Enterprise Grid does delete them, and so does uninstalling the Slack app from a workspace.

| Action | Claude Tag transcripts |
| --- | --- |
| Remove the organization-wide installation from the Enterprise Grid | Kept |
| Disconnect the Enterprise Grid | Deleted |
| Uninstall the Slack app from a workspace | Deleted |

Deleted transcripts are not recoverable through the Compliance API, which serves Claude Tag sessions to Claude Enterprise organizations through its remote session endpoints. Export what you must keep before taking either deleting action.